An IT administrator, Grace, distributed a company-wide rule discouraging Claude Code from touching a shared database. Later she found that one developer's sessions touched it anyway, although her rule was still in place and unedited.

Her rule was a `soft_deny` entry in the `autoMode` block of managed settings, which configures the classifier that reviews tool calls in Claude Code's auto mode. Claude Code combines `autoMode` entries from each scope. A developer can extend `environment`, `allow`, `soft_deny`, and `hard_deny` with personal entries but can't remove entries that managed settings provide. However, allow rules act as exceptions to soft block rules inside the classifier, so a developer-added `allow` entry can override an organization `soft_deny` entry. The combination is additive, not a hard policy boundary. To block matching calls before the classifier runs, Grace uses `permissions.deny` in managed settings.